**A new content block `type` in Inference hooks: what is guaranteed**

The `type` field is the one thing an unfamiliar Inference hooks content block promises to have. Such a block is a forward-compatible addition to the protocol, beyond `text`, `tool_use`, `tool_result`, and `attachment`. The AI security server, which Claude Enterprise organizations run to allow or deny requests, may let its policy examine whichever other fields happen to be present. It must not reject a request on the grounds that the block type is unrecognized.